**The `status` field of an Academy Enrollment**

`status` reports how far a member got in a Claude Academy course. It is an object with a `type` key rather than a plain string:

```json
"status": {
  "type": "enrolled"
}
```

The listed types are `enrolled`, `in_progress`, `completed` and `withdrawn`, and an unrecognized `type` should be treated as not completed. The Claude API returns this field from `GET /v1/organizations/academy/enrollments` to Claude Enterprise organizations using an Admin API key with the `read:academy` scope. Claude Platform (Claude Console) organizations and organizations with HIPAA readiness enabled cannot call it.